The Chatbase MCP server lets Claude fix wrong answers from a Chatbase AI support agent through a sequence of steps. Claude searches and exports conversations and call transcripts, then finds the questions the agent could not answer. After that it adds or edits knowledge sources, which can be links, text or Q&A (question-and-answer entries), and retrains the agent. Export is off by default in the connector's permissions, which the user sets per resource.